One Ruby method can consume both beta and non-beta Claude API streams, because the Anthropic Ruby SDK gives them identical helpers. The method below prints the text pieces and then returns the final message, in that order, since text is not yielded from a consumed stream.

```ruby
def print_and_collect(stream)
  stream.text.each { |text| print(text) }
  stream.accumulated_message
end
```

Only the call that opens the stream differs. Without beta features it is `client.messages.stream`. With them it is `client.beta.messages.stream`, which accepts a `betas: [...]` array.